A veterinary clinic network has three agents that book appointments through a scheduling MCP server. Each time the developer adds an agent, she asks the scheduling team for another access token and supplies it by hand. The MCP server already sits behind an OAuth authorization server, and she wants her own server to collect the tokens.

On self-hosted Claude Managed Agents, workload authorization grants (WAG) do this job. They are part of agent identity and are in beta. With grants set up, the server obtains an OAuth access token for each agent, in place of a token that the developer supplies. It signs a short-lived grant that identifies the agent and trades it at the authorization server that protects the MCP server. The agent can then call the scheduling tools. The operator sets up the server once for each MCP server.